**What keeps Claude Duet from doing something I never asked for, and can I wipe what it knows about me?**

Before Claude Duet, Anthropic's proactive agent for work, takes an important action, a separate safety system called a classifier checks that the action is in line with what you asked for. Anthropic says this is the same safeguard that protects Claude and Claude Code. You also have controls over your data: you can delete your Claude Duet history or reset what it remembers. Claude Duet asks you before it learns your writing style.